Claude for Teachers is an offering from Anthropic for K-12 schools and districts in the United States. It is provided as a free Enterprise offering, and the no-cost period applies to qualifying organizations through July 30, 2028. The offering includes premium Claude capabilities, among them teaching skills grounded in learning science and a direct connection to academic standards.